Two common teaching jobs are turning lesson ideas into materials and gathering information from the web. For research, Anthropic offers teachers a tool that has Claude read pages in Chrome and compile what is needed while the teacher works on something else, with no copying and pasting: Claude in Chrome. For materials, a written description of a worksheet, handout or slide deck yields a design draft that the teacher edits before sharing, through Claude Design.